# Decision guide: Claude Tag or Claude Managed Agents for a human-agent team?

Claude Academy's collection on human-agent teams, where people and AI agents work as one team, offers two starting points. One is to build a human-agent team with Claude Tag. The other is to build your own multiplayer agent with Claude Managed Agents.

**Choose Claude Tag if you want to hand tasks to Claude from a Slack channel.** The first task takes two steps. Confirm that Claude Tag has been added to your channel, and then send it a first message.

**Choose Claude Managed Agents if you want to build the agent yourself.** Managed Agents is a suite of APIs for creating production-ready agents. Three things are yours to define: the tools, the environments and the success criteria. The matching introduction, "Get started with Claude Managed Agents", is written for developers and walks through creating a first autonomous agent with the Claude API.

| Question | Claude Tag | Claude Managed Agents |
|---|---|---|
| What is the goal? | Build a human-agent team with Claude Tag | Build your own multiplayer agent |
| What is the first action? | Check the Slack channel, then send a message | Create an autonomous agent with the Claude API |
| Which resource starts you off? | "Hand Claude Tag your first task" | "Get started with Claude Managed Agents" |

A team lead who has a task ready and a Slack channel to send it from fits the Claude Tag route. A developer who needs to specify an agent's tools, environments and criteria for success fits the Managed Agents route.